**Briefing: The Numbers Behind the Zocdoc Plugin for Claude**

*What it is.* The Claude marketplace includes a plugin from Zocdoc. It lets a person working in Claude find in-network doctors (those who participate in the person's insurance plan), look at ratings from real patients, and book an appointment instantly.

*What the listing claims.* Five figures appear in Zocdoc's marketplace listing, and each one is the listing's own claim.

| Measure | Figure stated in the listing |
|---|---|
| Doctors | 250,000+ |
| Specialties | 200+ |
| Insurance plans | 20,000 |
| Appointments that take place within 48 hours of booking | One in three |
| Patients who trust Zocdoc to find and book care | More than 20 million |

*Breadth.* The first three rows describe coverage. Zocdoc presents its 250,000+ doctors, 200+ specialties and 20,000 insurance plans as the reason a user can find the right care and get seen sooner.

*Speed.* Two separate claims concern time. Booking is described as instant, which refers to the act of reserving a slot. The 48-hour figure measures the interval between that booking and the visit itself, and it applies to one appointment in three rather than to all of them.

*Reach.* The last row counts patients rather than doctors. According to the listing, more than 20 million patients trust Zocdoc for finding and booking care. That number describes Zocdoc's patients and is not presented as a count of people who use the plugin in Claude.